**Glossary of Streaming Names in the Claude API C# SDK**

**`RawMessageStreamEvent`.** The type of each item that an `await foreach` loop receives from `client.Messages.CreateStreaming(parameters)`. Its TryPick methods test which kind of event has arrived, and their names leave off the `Message`/`Raw` prefix.

**`TryPickStart`, `TryPickDelta`, `TryPickStop`.** The three TryPick methods on `RawMessageStreamEvent` whose names do not contain `ContentBlock`. They are short because the prefix has been dropped.

**`TryPickMessageStop`.** A name that does not exist on `RawMessageStreamEvent`. It is a natural guess, but the naming rule removes `Message`, and the real method is `TryPickStop`.

**`TryPickContentBlockStart`, `TryPickContentBlockDelta`, `TryPickContentBlockStop`.** The three methods for content block events. Together with the shorter trio, they make six TryPick methods.

**`Aggregate()`.** The one-line way to stream a request and receive only the final `Message` that the SDK has built:

```csharp
Message message = await client.Messages.CreateStreaming(parameters).Aggregate();
```

It counts as a pass over the stream, and every pass sends a new request, so it should not follow a loop over the events.

**`MessageContentAggregator`.** The class passed to `CollectAsync` to collect events from `client.Messages` while the code handles them.

**`BetaMessageContentAggregator`.** The class that takes the place of `MessageContentAggregator` when the stream comes from `client.Beta.Messages`.